How the tunnel was installed decides where a wrong domain or ID gets fixed in Claude Enterprise. An Owner or Primary Owner first reads the right values from the correct MCP tunnel's page. The operator then changes whichever is wrong and leaves the change undeployed for now. With Docker Compose, the edit goes into `.env` on the first host, under `TUNNEL_DOMAIN` or `TUNNEL_ID`. With Helm, it goes into the values, under `tunnel.domain` or `tunnel.id`. A research preview tunnel has to be on release 3.0.0 or later.